A Claude Pro, Max, or Ultra subscriber who has enabled usage credits (pay-as-you-go use beyond the plan's limits) may still see the warning about approaching the usage limit for a short time after using up a limit. That lingering message does not mean access has ended. As soon as the next request is processed on usage credits, the notification changes to "Now using credits."